To document a discounted cash flow (DCF) valuation, Anthropic's initiating-coverage skill has Claude pull data from two tabs that Task 3 added to the financial model. From `DCF` it takes columns A-C, labeled Assumption, Value and Source, for the first 20 rows. From `Sensitivity Analysis` it takes a grid whose rows are headed by WACC values and whose columns are headed by terminal growth rates. Task 5 of the skill, in the anthropics/financial-services repository's equity-research plugin, calls these the DCF Assumptions Table and the DCF Sensitivity Matrix.